**Q: A coworker told me `/proactive` and `/loop` in Claude Code are the same command. True? And can `/doctor` repair problems or only list them?**

Your coworker is correct. Claude Code 2.1.105 made `/proactive` an alias for `/loop`, so the two names invoke the same thing.

As for `/doctor`, it does more than list problems. Version 2.1.105 improved its layout with status icons and added a key for acting on the results: press `f` and Claude Code has Claude fix the issues that `/doctor` reported.